**Changed my agent's instructions and swapped a tool. Fastest sanity check?**

Start a test session in the Claude Console's inline session runner. For Claude Managed Agents, which is in beta, that is the fastest way to confirm that a system prompt and a tool selection produce the behavior you expect.

The runner is part of the Console's visual agent builder, so it's available right after you configure the agent. Begin the session, send messages that exercise the new instructions and the new tool, and follow the event stream as the session runs. If the result is off, revise the configuration and test again, all without leaving the page. Move to API code once the agent behaves as intended.